Writing a newsletter piece on how the MCP (Model Context Protocol) community organizes itself, Omar needs a date for when the group behind the public catalog of MCP servers first set down its mission and scope in writing. He has seen several dates and does not want to print the wrong one.

The group is the MCP Registry Working Group, which builds and maintains the official MCP Registry, an open catalog and API for publicly available MCP servers. Its charter's changelog dated the initial charter 2026-04-08, so April 8, 2026 is the date Omar should cite for that document. He should not confuse it with the later changelog entry of 2026-07-30, which recorded a leadership change: @tadasant stepped down as Lead, stayed on as a WG Member, and @rdimitrov became sole Lead.